**Choosing a thinking `display` value on Claude Platform: is cost a factor?**

*A teammate says the cheapest setup is whichever `display` option returns the least thinking text, since fewer tokens come over the wire. True?*

Your teammate is mistaken. The `display` value affects how much of Claude's thinking you see in a Claude API response, and the bill is identical for every value. Thinking tokens are charged as output tokens whether they're shown or hidden, so `usage.output_tokens` includes the full thinking either way.

Pick `display` according to what your application needs to show. To reduce spend, change how much thinking happens: a lower effort level makes Claude think less often and for less time, with some risk to quality on hard tasks.